A person who already holds the broadest predefined IAM role on Claude Models on Google Cloud (Anthropic managed) gains nothing from also receiving a narrower one, because each of the three roles includes the role below it. From narrowest to broadest, these permission bundles are `roles/claude.viewer` (Claude Viewer), then `roles/claude.user` (Claude User), and finally `roles/claude.admin` (Claude Admin).